The runner and the orchestrator are the two processes that you operate in a Claude Code self-hosted environment, a public beta for Team and Enterprise plans. The runner executes Claude Code cloud sessions on your hosts. The orchestrator is optional: it handles autoscaling by starting runners as sessions queue. Both processes run on Linux or macOS hosts, and Windows isn't a supported runner host. For the authoritative list of flags on the version you have installed, run:

```bash
claude self-hosted-runner --help
```